Two teams at an agency shared Anthropic's computer-use-best-practices quickstart from the claude-quickstarts repository. One ran brief tasks, the other long visual sessions, and both asked whether the stock context settings fit them.

The defaults are:

```
image_prune_min=3
image_prune_interval=40
autocompaction_trigger_tokens=150_000
```

These control how many screenshots survive pruning, how often pruning rolls over, and when the server summarizes the conversation. They are tuned so that screenshot-heavy runs prune before ever reaching the summarization trigger, while screenshot-light runs do neither.

The README gives each team its own adjustment. For a consistently short workload, it recommends `image_prune_strategy="none"`, with summarization left as a rare safety net. For a consistently long and visual workload, it recommends lowering `image_prune_interval` and keeping summarization for the text that pruning cannot remove.